# Worked example: choosing `pids_limit` for a Claude Code self-hosted runner on Docker

A team runs Claude Code cloud sessions on its own runner through a self-hosted environment, a public beta feature of Team and Enterprise plans. The runner's container uses `--capacity 4`, so four sessions can run at once. The team needs a value for the container's `pids.max`, the cgroup limit that counts both threads and processes.

**Setup.** An engineer creates an environment just for the test. Sessions go to an environment and not to a chosen runner, so the test runner must be the only one in it. She starts that runner at `--capacity 1`, with nothing else in its container and no other runner on the host, and finds its cgroup directory before starting a session.

**Measurement.** One session runs a representative build. Afterward, `pids.peak` in the cgroup directory reads 300. Without that file, she would have sampled `pids.current` once a second during the build and kept the maximum as a low estimate, since peaks between samples are missed.

**Arithmetic.** Docker's limit covers one container, so the multiplier is this runner's capacity: 300 × 4 = 1,200. A limit shared by several runners would use the sum of their capacities. Nothing else shares this limit, so no other peak is added. She picks 2,400, which leaves room for builds twice as heavy. A lower value would stop a fork bomb sooner.

```yaml
services:
  claude-runner:
    pids_limit: 2400
```

Outside Compose, the equivalent is `--pids-limit`.

**Follow-up.** To learn whether the limit was ever reached, she searches the host's entire kernel log with `dmesg` for `cgroup: fork rejected by pids controller in` together with a cgroup path. Recent lines alone aren't enough, because only a cgroup's first refusal is logged.